**Getting a rejected async result through to Claude**

When a message thread in the Claude Messages API turns away an async tool result with a 404 error, the result can still be delivered. Rebuild the conversation from the copy that your application stored, add the result, and start a new thread with it. That works because a thread's opening request, the create request, takes the same results as a request with no `thread`. Keep the handler for `thread_not_found` in place afterward: new threads expire too, and some repeat the error for each request that brings a later result.